**Q: Mirroring images for Claude Enterprise MCP tunnel 3.0.0. Proxy and setup: one image or two? Digest too, please.**

One image covered both jobs. In release 3.0.0 of the Claude Enterprise MCP tunnel stack (December 15, 2026), `tunnel-gateway` `v1.0.0` was the proxy image, and it also ran the setup component. Its digest was:

```text
sha256:c146ff0fe686494319ef97252d598165e0ae04f75ab0be15b1639bb4db176593
```

The release listed no separate image for setup. Its only other container image was the tunnel client, `tunnel-client` `v0.4.9`, which had a digest of its own. If you deploy with Docker Compose, the image digests in the deployment directory's `.env` file are what tie the deployment to a release, so you can compare the value above with the one recorded there.